**Looking for the Google OAuth fields on a Claude Desktop version before 19.28495.1**

An administrator configuring in-app Google sign-in for Google Cloud's Agent Platform may not find **Google OAuth client ID**, **Google OAuth client secret** or **Google OAuth scopes** in Claude Desktop on 3P. With **Credential kind** on **Interactive sign-in**, the app version can explain the difference. On versions earlier than 19.28495.1, the same fields in the **Vertex AI credentials** card carry names that begin with **Vertex OAuth**.